**Forecasting the monthly Claude bill**

Grace, a finance analyst at a retailer, is building a budget and needs to know what drives the company's Claude cost: the number of people or something else. She also needs an actual figure for each line.

The retailer's members hold Standard and Premium seats, which marks it as a legacy seat-based Claude Enterprise plan. Such plans charge a flat monthly fee per seat, and that fee includes usage limits. Standard comes with core Enterprise features and its limits, while Premium adds higher limits. Usage credits, which Owners can enable so that people keep working past their limits, are worth asking about too.

For specific seat-based pricing, Grace contacts the organization's Anthropic Contact or Anthropic's Sales team. Her forecast should also note that the plan transitions to the usage-based single Enterprise seat at the next contract renewal.